While writing unit tests for a food-bank inventory agent, a volunteer developer asks which fixtures her shell handler needs. For the bash tool on the Claude API (`bash_20250124`), Claude's input comes in two shapes, and the handler has to accept both.

The first asks the application to run a command:

```json
{"command": "ls -la *.py"}
```

The second asks it to restart the bash session:

```json
{"restart": true}
```

The `command` field is required unless `restart` is being used, and `restart` is optional. A handler that insists on `command` in every call would reject a valid restart request, and one that insists on `restart` would reject ordinary commands. She writes one test for each shape. The first expects the command's output in a `tool_result` block. The second expects a new shell process and a `tool_result` that confirms the restart.